**Worked example: reorganizing and retiring a Claude Managed Agents memory store**

A team keeps release notes as memories, which are text documents in a Managed Agents memory store (beta). The release has shipped, and the team wants to tidy the store and then freeze it.

The work begins with a check that the ID points at the intended store, using `GET /v1/memory_stores/{memory_store_id}` (GetMemoryStore). The same path would accept `POST` for UpdateMemoryStore or `DELETE` for DeleteMemoryStore, but the team wants to keep this store.

Next comes an inventory. `GET /v1/memory_stores/{memory_store_id}/memories` (ListMemories) takes `path_prefix` and `depth` filters, which limit the results to the draft notes. The response mixes `Memory` and `MemoryPrefix` items, so the script checks each item's type and collects the `mem_...` IDs of the memories.

One draft deserves a permanent name. A rename is an update: `POST /v1/memory_stores/{memory_store_id}/memories/{memory_id}` (UpdateMemory) with a new `path`. The same call could revise `content` too. Unlike create, which targets a path, update finds its document by ID.

The remaining drafts are removed with `DELETE /v1/memory_stores/{memory_store_id}/memories/{memory_id}` (DeleteMemory). The script passes the optional `expected_content_sha256` on each delete, since the `precondition` object belongs to update alone.

Finally, the team calls `POST /v1/memory_stores/{memory_store_id}/archive` (ArchiveMemoryStore). The rename had to come before this step, because an archived store accepts no writes and archiving cannot be undone. The deletions could have waited: deletes, API reads and redaction remain available on an archived store, although new sessions can no longer attach it.